**Skipping between your prompts in a Claude Code transcript**

A long conversation in Claude Code's transcript viewer (opened with `Ctrl+O`) can be browsed one user prompt at a time, provided fullscreen rendering is active. The keys borrow vim's paragraph motion: backward to the earlier prompt is `{`, and forward to the later one is `}`. Under the same fullscreen condition, the help panel of keyboard shortcuts is shown or hidden with `?`.